**How to Set Up PHP LSP in Claude Code**

This procedure adds PHP code intelligence to Claude Code through PHP LSP, a plugin listed in the Claude marketplace. The plugin connects Claude Code to Intelephense, a language server, meaning a program that analyzes source code and supplies information about it to a development tool. The marketplace listing calls Intelephense a high-performance PHP language server.

**Step 1: Install Intelephense globally.** The plugin depends on a global installation of the language server, made with npm:

```
npm install -g intelephense
```

This is a requirement of the plugin, so it should not be skipped.

**Step 2: Install the PHP LSP plugin.** Add the plugin to Claude Code from its marketplace listing.

**Step 3: Work with your PHP files as usual.** According to the listing, Claude gains enhanced PHP intelligence automatically after the plugin is installed, provided Intelephense is in place. You carry on with your normal PHP work.

**What the listing says to expect.** While you work, Claude is said to draw on the language server for three things: better code understanding, accurate suggestions and reliable refactoring assistance. Refactoring means restructuring code without changing what it does. The listing adds that the plugin improves Claude's grasp of your PHP codebase's structure and lets it move precisely among files, classes and methods.